**Before I adopt automatic caching for Claude's Messages API: which platforms had it at launch, and does it rule out finer control?**

At its launch on February 19, 2026, automatic caching was available on the Claude API and Microsoft Foundry. Those were the two platforms named that day.

Finer control stayed possible. Automatic caching, enabled by a single `cache_control` field in the request body, cached the last cacheable block and advanced the cache point as the conversation grew. It worked alongside the existing block-level cache control, so a team could let the system follow the conversation while still using block-level settings for fine-grained optimization.